The briefing deck saved as `./out/briefing-<client>.pptx` is the output of the Meeting Prep Agent managed-agent template in Anthropic's anthropics/financial-services repository. It comes from a tier that never opens client-provided content directly and that has no connectors. Equipped with `Read`, `Write` and `Edit`, this tier is labelled the Write-holder of the three-tier split, and its name is `pack-writer`.